A rising number can mislead the very person who produced it. This happens when a developer shapes a Claude-powered app around particular eval cases and then uses those identical cases to grade the result, so the grade partly reflects the fitting. Avoiding this self-deception, tuning and scoring on one set of cases, is a requirement of eval hill-climbing, the iterative run-change-rerun workflow started by `/claude-api hillclimb`.